An administrator who hopes to confine Claude's SharePoint searches to a few chosen sites can't do that with the Microsoft 365 connector, because site-level limits aren't available for it. What bounds a search is the connected person's own permissions. Claude looks across the whole tenant (the organization in Microsoft Entra), and it does so as that person, reaching only what their Microsoft 365 account already has access to.